To add compaction to an agent loop in the Anthropic Python SDK, the Claude Cookbook's August 9, 2026 cost guide used the beta messages endpoint, `client.beta.messages.create`, and supplied two things. One was a `betas` list with both the context-management beta and the compaction beta. The other was a `context_management` object whose `edits` list named the compaction edit. Below a context of 50K the edit stays armed and inactive. The two arguments, ending in the edit type `compact_20260112`:

```python
betas=["context-management-2025-06-27", "compact-2026-01-12"],
context_management={"edits": [{"type": "compact_20260112"}]},
```